Tool search gives Claude API agents a way to discover tools dynamically without losing the prompt cache. The cache depends on a matching prompt prefix, and adding or removing tools in the middle of a session invalidates it. Tool search avoids that outcome because it appends newly found tool schemas and does not swap out the existing definitions. The prefix that was already cached is preserved.